**An "unlimited" toggle that can't be switched back**

An admin panel for agent sessions might offer a switch that turns the spending limit off and on. In Claude Managed Agents (beta), only the off direction works. A session accepts a budget when it is created, and once that budget is removed the session cannot receive a new one. A panel that needs to grant extra headroom while keeping a ceiling should edit the limit's value, which is `max_list_cost`, and reserve `"budget": null` for sessions meant to stay uncapped for good.